Noah, a freelance web developer, used Claude Desktop to have Claude Code fix a build script on his rented Linux server. The fix finished hours ago, yet a Claude Code process still shows up in the server's process list.

Finishing a task doesn't end the process. In a Claude Desktop SSH session, the session's Claude Code process keeps running on the remote machine after its work is done. Quitting Desktop isn't a dependable fix, since on Linux or macOS the process can outlive the connection.

The way to end it is to archive the session in Claude Desktop. Timing matters: Noah archives it while Desktop is connected to the remote machine. Administrators who see such processes can ask the user to do the same.